**If I enable sandboxing but forget to install bubblewrap, Claude Code just errors out and blocks the commands, right?**

No, the default is the opposite. When the Bash sandbox fails its startup check, and a missing bubblewrap is one cause, Claude Code runs Claude's commands unsandboxed, without the limits on writable folders and reachable hosts. The sandbox on Linux and WSL2 uses both bubblewrap and socat. On Debian or Ubuntu, install them with this command and restart Claude Code:

```bash
sudo apt-get install bubblewrap socat
```

In Claude Code v2.1.327 or later, `/status` shows a **Sandbox not running** line with the reason. For the behavior you expected, set `sandbox.failIfUnavailable` to `true` in `~/.claude/settings.json`, which makes Claude Code refuse to start.